Buried in the eval script for a concert-ticket support bot is a small helper that catches any failed Claude API request, sends it again, and returns only the final success. Runs always look clean, and nobody can say how many requests were repeated.

That helper needs changes before the team begins hill-climbing, meaning repeated rounds of editing the app and scoring it on a fixed eval. Request retries in the runner have to meet two conditions. They back off with jitter: the runner waits before trying again, with some randomness in the wait. They are also counted, so that retries are visible instead of absorbed.

Both conditions belong to the checks that must pass before round 1 of the `/claude-api hillclimb` workflow. `runner-scaffold.mjs` asserts them by default, while a runner the team wrote itself has to be checked explicitly.